Taking a service account out of a workspace with the Anthropic Go SDK means passing the workspace ID, not the service account ID, as the positional string. The sibling methods `Workspaces.List` and `Workspaces.Add` expect a service account ID in that position, so the calls are not interchangeable. The request is DELETE /v1/organizations/service_accounts/{service_account_id}/workspaces/{workspace_id}, made by the beta method `client.Beta.Organization.ServiceAccounts.Workspaces.Remove`, which yields `*anthropic.BetaOrganizationServiceAccountWorkspaceRemoveResponse`. Here `client` is the SDK client and `ctx` is a `context.Context`.

```go
// addParams is an anthropic.BetaOrganizationServiceAccountWorkspaceAddParams
member, err := client.Beta.Organization.ServiceAccounts.Workspaces.Add(ctx, serviceAccountID, addParams)

// removeParams is an anthropic.BetaOrganizationServiceAccountWorkspaceRemoveParams
resp, err := client.Beta.Organization.ServiceAccounts.Workspaces.Remove(ctx, workspaceID, removeParams)
```